**Empty tool list after adding a tunneled connector: I keep changing random things**

*Two hours in on a Claude Enterprise MCP tunnel. I've retyped the URL four times. Is there a method?*

Yes: follow the request along its path, one point at a time, to see where it stops.

1. Confirm that the tunnel client is connected. **Ready** on the tunnel's page doesn't tell you this.
2. Confirm that the connector's organization lists the tunnel under **Tunnels**.
3. Confirm that the tunnel has a certificate and no longer shows **Needs certificate**.
4. Confirm that the URL's subdomain matches a route in each install.
5. Confirm that the URL includes the MCP server's path, such as `/mcp`.

The same order applies when adding the connector fails outright. The URL comes last, so rule out the first three points before editing it again.